**Is a packaged instruction worth building when users can just ask?**

Devon runs a documentation team and has built a Model Context Protocol (MCP) server for handling documents with Claude. His writers already type "convert report.pdf to markdown" and get decent results, so he doubts there is anything left to add.

The missing piece is an MCP prompt, a pre-built set of instructions that the server offers to clients, the applications connected to it. Its value is output quality. The writers can do the task on their own, but they will probably get much better output from a specialized prompt designed specifically for document formatting. As the server's author, Devon can engineer that prompt carefully, test it thoroughly and then offer it through the server, so that his writers use it in place of their one-line request.